**Q: I handle a lot of renewals and don't want to re-supply our fallback positions and standard terms to Claude Cowork every single time. What's the fix?**

Create a Claude Cowork project from your procurement folder. Your fallback positions and standard contract terms then stay attached for every vendor renewal. The deal-specific material for each renewal still goes together in one working folder, such as `Procurement / Northwind-renewal-2026`. That folder holds the current agreement, the renewal proposal, your usage export and the comparable quotes, and it is where Cowork writes the redline table and negotiation brief. The project is what carries your standing positions from one renewal to the next.